A cost accountant distrusts any report whose arithmetic might differ from Tuesday to Wednesday. She asks how an AI-built morning report can be consistent, and what happens on a night when the calculation code fails.

The morning-plant-pulse skill in the Claude for Manufacturing plugin does its join step and its report step in a compute engine that ships with the skill, so every run computes the same numbers the same way:

```
python3 -I <this skill's folder>/scripts/pulse_compute.py --exports <export folder> \
  --out pulse-output [--day YYYY-MM-DD] [--profile <profile_path>] [--rates <rates_path>]
```

Two failures are covered: the engine cannot run because there is no code execution, or it exits non-zero. In either case the skill tells Claude to do the two steps through `data-consolidate` and `daily-production-report` as written, and to say which happened. Claude is told never to mix the two methods.